A patent search startup has a prior-art scan that takes several minutes, and users stare at a frozen chat until it returns. The fix is async tools on the Claude Messages API: answer the call at once with a `tool_result` whose `status` is `"running"`, declare the wait tool, and send the outcome later. First the team checks its stack.

- **Supported:** prompt caching, thinking blocks in earlier responses, token counting, context editing, compaction at a token threshold, structured outputs, mid-conversation tool changes and the advisor tool. Forced tool use works where the model and the thinking setting allow it.
- **Supported with limits:** server-side fallback, the `thread` field, server tools, the MCP connector and programmatic tool calling. Calls of those last three can't be async.
- **Not available:** batch processing and compaction on demand.

The scan is a custom tool in a live chat, so it qualifies.